**Worked example: deleting a spend limit through the Claude API**

An administrator wants to remove one spend limit from an organization, using the beta Spend Limits API of the Claude API. The limit's ID is already known, and it appears below as the placeholder `{spend_limit_id}`.

First the administrator retrieves the limit by ID to confirm that it is the right one:

```
GET /v1/organizations/spend_limits/{spend_limit_id}
```

The deletion uses the same path with a different method:

```
DELETE /v1/organizations/spend_limits/{spend_limit_id}
```

The reply is a `SpendLimitDeleteResponse` object with three fields:

```json
{
  "type": "spend_limit_deleted",
  "spend_limit_id": "{spend_limit_id}",
  "id": "{spend_limit_id}"
}
```

Here `type` is `"spend_limit_deleted"`, and `spend_limit_id` is a string holding the ID of the limit that was deleted. The `id` field always carries the same value as `spend_limit_id`, but it is deprecated. A script that records the deletion should therefore read `spend_limit_id`.

Suppose instead that the call fails with HTTP status 403 and the error code `spend_limits_admin_api_writes_not_enabled`. This error means that the organization cannot retrieve, set or delete spend limits with an Admin API credential. Although the code contains the word "writes", retrieval is covered too, so the error concerns both the `GET` and the `DELETE` in this example. The error's `details` value is a `BetaSpendLimitsAdminAPIWritesNotEnabledErrorDetails` object, whose `error_code` field repeats the same string.